List Workspace Rate Limits, which returns a workspace's rate limits, uses a longer URL on Google Cloud (Anthropic managed):

```
https://claude.googleapis.com/v1/projects/$ANTHROPIC_GOOGLE_CLOUD_PROJECT/locations/global/claudeOrganization/invoke/v1/organizations/workspaces/$WORKSPACE_ID/rate_limits
```

The host is `claude.googleapis.com`. The path opens with the Google Cloud project and the location `global`, continues with `claudeOrganization/invoke`, and only then gives the Claude API path, `/v1/organizations/workspaces/$WORKSPACE_ID/rate_limits`.